**Q: I keep extra skills outside `skills/` in my Claude Code plugin. I've avoided setting the `skills` key because I expect it to override the default folder. Will it?**

It won't. The `skills` key in `.claude-plugin/plugin.json` is additive: Claude Code scans the locations you list in addition to the default `skills/` directory.

Give it one path or an array of paths, relative to the plugin root. Each path can have either of two shapes: a directory containing `<name>/SKILL.md` folders, or a single folder with `SKILL.md` directly inside it. The value `"."` refers to the plugin root itself.

```json
{
  "name": "deploy-tools",
  "skills": ["./extra-skills/"]
}
```

With this manifest, both `skills/` and `extra-skills/` get scanned.